**An unknown key hash shows up on a checkpoint signature**

If you wrote your own checker for the beta Access Transparency transparency log and it stores Anthropic's keys locally, a key hash it does not hold is its cue to download those keys again. What it downloads is the verifier key set. The other design, which pins published key fingerprints, must be updated in advance of a rotation: give it both the new fingerprint and the switch date before the switch takes place.